**`egressProxyPacUrl` takes precedence over `egressProxyUrl`**

`egressProxyPacUrl` wins when it appears together with `egressProxyUrl` in the managed configuration of Claude Desktop on 3P. The first key points to a PAC (proxy auto-configuration) script and the second names a single proxy address. If an administrator sets both, the app follows the PAC script rather than the fixed address. Both keys are honored only in Claude Desktop 1.44121.1 or later; older releases keep to the OS proxy settings.